**Did Jumpcut pick Claude without comparing it to other models? I assumed they just went with one vendor.**

That assumption is mistaken. Dilip Rajan, Co-Founder and Head of Product of Jumpcut, said the company "ran tests and evaluations across all major foundation models." According to Rajan, those tests showed Claude performing best at the summarization and creative analysis subtasks within the multi-step script breakdown process used by ScriptSense, Jumpcut's screenplay analysis product. He described the end result as "more context-rich results that help entertainment teams make informed decisions faster." Anthropic's case study on Jumpcut, where he is quoted, names Claude 3 Opus as the model the company uses.